Tests, code review, and staged rollouts are what stop a particular kind of error from shipping at etoro, Anthropic's case study says. The error is Claude getting etoro's in-house conventions wrong while sounding sure of itself. The company, which built most of its new mobile app with Claude Opus 4.6 and Claude Opus 4.8 in Claude Code, is direct about this, and the phrase "sometimes confidently wrong about our own conventions" comes from its CEO, Yoni Assia.